**Attach request with a new bucket ID**

The attach request is also how the Admin API moves a workspace from one customer-owned bucket to another under Enterprise Frontier Safeguards (EFS, in beta). Register the new bucket, activate it, and then send the request with the new bucket's ID. If `transcripts_storage`, the field for where Transcripts and Safety Cases go, names the old bucket, set it to the new ID in that same request. Don't detach the old bucket first, or new Sealed Safety Data can go to Anthropic-managed storage.